**Finding which Claude Code profile changed and between which versions**

To tell which Claude Code managed-settings profile an update touched, look in the Claude API's compliance activities feed (`GET /v1/compliance/activities`) for a tagged ID that begins with `cmsp_`, held in `profile_id`. Two numbers bracket the update: the version just before it is `previous_version`, and the version just after it is `current_version`. An array of objects named `attestations` may also be present, since it is optional. These fields appear on the activity type `org_claude_code_managed_settings_profile_updated`.

```json
{
  "type": "org_claude_code_managed_settings_profile_updated",
  "profile_id": "cmsp_...",
  "previous_version": 3,
  "current_version": 4
}
```

The example shows only some of the activity's fields.